# Questions about callers and approvals in Managed Agents on Amazon Bedrock

These answers cover the agent object used by the beta endpoint `POST /anthropic/v1/agents`.

**How do I find out who created an agent?**
Read `created_by`. It describes the creating caller in one of four shapes: `person_actor` with `issuer` and `subject` for a person who signed in through an identity provider, `role_actor` with `arn` and `role_id` for an IAM role, `iam_user_actor` with `arn` and `iam_user_id` for an IAM user, or `root_user_actor` with `arn` for an AWS account's root user.

**Does `created_by` change when someone updates the agent?**
No. Every version of the agent carries the same value.

**Can the field be empty?**
Yes. It is null if no creator was recorded.

**An `iam_user_actor` ARN matches no current user name. Why?**
The user may have been renamed. The stored `arn` is the one that the user had when the request was made. Renaming alters an IAM user's ARN and leaves `iam_user_id` untouched, so look the user up by ID.

**Who decides whether a custom tool call goes ahead?**
The server decides, following the tool's `permission_policy`. Under `always_allow` it permits the call. Under `always_ask` it requests a `user.tool_confirmation` before anything else. Under `auto` it evaluates the individual call and may allow it, ask about it or refuse it.

**Who runs the custom tool?**
A custom tool is executed by the API client, which learns of each call from an `agent.custom_tool_use` event.